A tool call in a Claude Managed Agents session may stop and wait for the application's approval. The event loop that reads the session's stream is the place to answer it. Blanket approval is ruled out: sending `allow` for each paused call is never appropriate, and an unattended run should send `deny`. This pausing can occur under the `auto` permission policy, which a TypeScript agent definition sets with `permission_policy: { type: "auto" }`, for instance in the toolset's `default_config`.